A slide for a slide-deck accessibility startup's board lists three chart-reading numbers in one column: a public leaderboard score, a Claude Opus 5.5 system card score, and a score from Anthropic's cost measurements. All say "Chartography," but they do not belong together.

Anthropic's cost measurements ran Surge AI's complete 100-question Chartography set on Claude Managed Agents in the standard cloud sandbox. Claude Sonnet 4.6 graded instead of the reference judge, and tools were available, so those scores cannot be compared with the published leaderboard. The Claude Opus 5.5 system card uses a different grader and `max` effort, so its results are not comparable either. The scores compare only across configurations within Anthropic's cost measurements. Even there, runs of one configuration differed by up to 10 points, so the startup should treat small gaps with caution.